**Meeting minutes: architecture review for a Claude bike-repair helper**

*Topic.* A bicycle maker's helper uses the Claude API. Riders paste a link to a product page or upload a shop receipt, then ask about maintenance. The goal is non-promptable status, which rests on limits the product enforces over what end customers send or see.

**Item 1: instructions.** The group went through the two guardrails that limit instructions: writing every instruction ourselves, and protecting against hidden instructions. The first was already met, as riders have no setting that changes Claude's directions. The second wasn't. Tomas pointed out that web pages and files are both known carriers of hidden instructions, along with transcripts, and the helper accepts two of the three. *Decision:* apply Anthropic's guidance on indirect prompt injection to links and receipts.

**Item 2: maintenance answers.** These are written in sentences, so the output guardrail is to use sources we control. *Decision:* Claude answers solely from our service manuals, and the app verifies each reply against the manuals with citations before showing it.

**Item 3: part lookup.** A separate screen is planned to use structured outputs, with Claude returning part IDs for our code to look up. Mei noted that the company uses a customer-managed key. What such a key turns off or changes includes structured outputs with some models. *Decision:* check this for the model we intend to use before committing to the design.

*Actions.* Tomas owns item 1, Dana owns the citation check, and Mei reports back on the key.